SDK authorization in the React Native wrapper for the Zoom Meeting SDK is handled with a Meeting SDK JWT. An app hands that JWT to the wrapper in the `initSDK` call, where it goes by the name `jwtToken`, so the call is written `initSDK(jwtToken)`. The Zoom plugin, a Claude plugin for building Zoom integrations found in the `anthropics/knowledge-work-plugins` GitHub repository, describes the token this way in its auth and token model.